**Where can I actually turn on Remote Control? Is it terminal-only?**

No. Remote Control is the Claude Code feature that lets you continue a session running on your machine from claude.ai/code or the Claude mobile app, and you can start it from the CLI, the Claude Desktop app, or the VS Code extension. The CLI gives you three ways in:

```bash
claude remote-control     # server mode
claude --remote-control   # interactive session
```

The third is typing `/remote-control` inside a session that's already running. In the Desktop app and VS Code, the `/remote-control` command is what you use. The feature is available on Pro, Max, Ultra, Team, and Enterprise plans and doesn't work with API keys. On Team and Enterprise, an Owner has to enable it first in the Claude Code admin settings.